A whole shift of output lands on the wrong day, on every report that follows, if a plant's day boundary is set incorrectly. That risk is why Claude for Manufacturing does not default to midnight and does not skip the question when the answer seems plain. For a shift starting at 23:00, Claude asks whether its output counts toward the day it started or the day it ended, and when the production day begins. The `onboarding` skill makes this production-day boundary a separate, direct question in its time interview, phrased in the plant's own terms.